**Q: New to this. How do I get the sample status line script onto a Mac or Linux test machine with permissions Claude Desktop will accept?**

Claude Desktop on third-party (3P) runs a status line program only when root owns the file and every parent folder, with no write access for group or others. Save the macOS and Linux sample as `status-line`, then run these commands in your terminal:

```bash
sudo mkdir -p /opt/example/bin
sudo cp status-line /opt/example/bin/status-line
echo "410 500" | sudo tee /opt/example/budget.txt
sudo chown -R 0:0 /opt/example
sudo chmod 755 /opt/example /opt/example/bin /opt/example/bin/status-line
sudo chmod 644 /opt/example/budget.txt
```

The `chown` command gives root ownership of everything under `/opt/example`, and mode `755` leaves the folders and program writable only by root. Then point the `sessionStatusLine` key at `/opt/example/bin/status-line`.